**Reading Claude's reply text in Python**

To get Claude's answer as text ready for JSON extraction, install the `anthropic` package with `pip install anthropic`, create a client, send a user message with a model name and `max_tokens=1024`, and take the text of the first content item. This is the pattern of the Anthropic Python SDK that appears in the Claude Cookbook "JSON mode" recipe of March 3, 2024, which runs on the legacy Claude Haiku 4.5:

```python
from anthropic import Anthropic

client = Anthropic()
message = client.messages.create(
    model="claude-haiku-4-5",
    max_tokens=1024,
    messages=[{"role": "user", "content": "Give me a JSON dict of athletes & their sports."}],
).content[0].text
print(message)
```